# Responses that stop early in the Anthropic Go SDK

A response from Claude can end before the work is done, for example when it reaches a limit. The Anthropic Go SDK (anthropic-sdk-go) gained several tools for handling stopped responses in December 2026.

**Resumption.** Version 2.27.0 (2026-12-22) added support for continuing a response that stopped at a limit. It takes two steps: the caller sends the `resumption-2026-10-08` beta and enables `resumption`. The same release added `server_timeout_minutes`, which sets how long the server works on a request.

**Client helpers.** Version 2.27.0 also introduced `betaresumption.WithResumes` and `ResumeIf`, which continue a turn that stops early. Threads and tool runners began resuming stopped turns in that release.

**A new stop reason.** One day earlier, version 2.26.0 (2026-12-21) added the `schema_enforcement_failed` stop reason, together with the models `claude-opus-5-6` and `claude-sonnet-5-6` and thinking titles (beta). Version 2.27.0 followed by adding `schema_enforcement_failed` to the beta `stop_details` types.

**A changed type.** In the beta types, `stop_details` became a union in 2.27.0, meaning a value that can be one of several types. Go code that reads a refusal's fields from `stop_details` has to check the type first, because the value is no longer always a refusal.

**Refusals in traces.** Refusals also became visible in instrumentation. Version 2.22.0 (2026-12-14) added the refusal category to the client's OpenTelemetry spans, the records of individual operations in a trace.